`finance-insights` is a reporting skill within the Windsor.ai for Finance plugin for Claude. Working through Windsor.ai, it reports, ranks, compares and trends finance performance across Stripe, QuickBooks, PayPal, Xero, Chargebee and Braintree. Its description says to use it when the user asks about topics such as revenue, charges and refunds.